**Delete File success response (Claude API)**

Delete File, the Claude API endpoint at `DELETE /v1/files/{file_id}`, answers a successful call with HTTP status 200 and a JSON body. An example body looks like this:

```json
{
  "id": "file_011CNha8iCJcU1wXNR6q4V8w",
  "type": "file_deleted"
}
```

Here `id` names the file that was deleted, and `type` carries the value `"file_deleted"`, which is the deleted object type used for every file deletion.